**SEP-2567 on opt-in sessions and list caching**

SEP-2567, the Model Context Protocol (MCP) proposal created 2026-03-11 that removes sessions, argues that optional sessions would still block list caching. A client has no advance way to tell whether a server opts into session-scoped mutation of its lists. It therefore has to call `tools/list` again for every session on every server, even though few servers would opt in. The proposal attributes the resulting `O(subagents × servers)` cost to sessions being possible, not to sessions being used.